A regional credit union's nightly job compares its HR export with the member list of its Claude Console organization and corrects any difference. The export labels everyone a regular user, including the three admins. For months the job tried to change their role, the requests failed, and the developer filtered those errors out of the logs.

That failure was acting as a guard, and it may be gone. As of the January 7, 2027 release notes, the Admin API could manage admins in most Claude Console organizations. Requests to remove an admin or change an admin's role used to fail and can now succeed. Anyone whose script syncs members from another system should check what it sends for admins. Here the developer needs to correct the three roles in the export, or make the job skip those accounts, before a run demotes them.